The build file of a Java school-timetabling system lists the Anthropic SDK at a version chosen long ago. Now the district wants Claude billed through Google Cloud Marketplace, and the developer plans to add one new dependency at its newest version and leave the old line alone.

Both lines have to match. Claude Models on Google Cloud (Anthropic managed), the Claude API that Anthropic operates behind a Google Cloud project, needs two Java artifacts kept at the same latest version:

- `com.anthropic:anthropic-java`
- `com.anthropic:anthropic-java-google-cloud`

The Google connection is supplied as a backend, an object handed to the client builder. The class is `GoogleCloudBackend`, from `com.anthropic.googlecloud.backends`:

```java
var client = AnthropicOkHttpClient.builder()
    .backend(GoogleCloudBackend.fromEnv())
    .build();
```

Because the newest major SDK versions send API version `2026-10-21`, which rejects some requests older code sends, the existing calls need review during the upgrade. The Google Cloud client is in beta.